**Q: I've heard Claude Code has a fast mode, and I've been hunting for the toggle in Claude Desktop since our agency moved us to Claude for Government. Where is it? Does my admin have to unlock it?**

You won't find it, because Claude Code's fast mode isn't available in Claude for Government. That applies to Claude for Government as a whole, so asking your administrator won't get you access.

What you can change in Claude Desktop is the model itself. The model picker shows which Claude model answers you and lets you switch among the models that come with the seat tier your organization assigned to you.